Customer-facing copy, legal or medical text, regulated content, and anything else a human must own call for a person's sign-off before an edit takes effect. When an eval hill-climbing loop (repeatedly changing a Claude-powered app and rescoring it on a fixed eval) works on such material, the recommendation is to skip the default of applying changes first and reviewing later. Each round's diff gets a yes or no beforehand, a choice stored as `approve_each_round` in `_state.json`.